**The Color & Theme bullet of `<frontend_aesthetics>`**

In `<frontend_aesthetics>`, Anthropic's sample system prompt for frontend design with models such as Claude Opus 4.5 and Claude Opus 4.6, the color instruction reads:

```text
- Color & Theme: Commit to a cohesive aesthetic. Use CSS variables for consistency.
Dominant colors with sharp accents outperform timid, evenly-distributed palettes. Draw
from IDE themes and cultural aesthetics for inspiration.
```

The bullet covers commitment to one look, a mechanism for keeping it consistent, a preferred palette shape and two places to find ideas. The prompt separately singles out purple gradients on white backgrounds as a clichéd scheme for Claude to avoid.